**A circuit board layout that succeeded on a newer Claude model**

Reliable circuit board layout was beyond earlier Claude models, according to Anthropic's science team. Anthropic tried again with a newer model, one brief prompt and the design software of a circuit board company with which it has a commercial relationship. The model produced a speakerphone's circuit, board layout, case and firmware. When engineers built it, the circuit needed no fixes, although the prototype never went through validation or certification. Claude Academy's beta course AI Fluency for Scientists presents this account as "From a short prompt to a working speakerphone."